**Summarizing a long Claude conversation automatically or on request**

A developer who wants older context condensed without asking for it each time can let the Claude API do so within the request when the conversation's token count hits a threshold. That behavior is threshold compaction. An application that prefers to pick the moment itself can ask Claude for a summary and have it stand in for the earlier messages. The Messages API provides this second approach under the name on-demand compaction.